**Replacing the connector icon or listing logo on an MCP App**

Several spots in Claude can carry a developer's own image for an MCP App: the tile on the Artifacts page (for an app with an entry point), the tab of a view when the side panel displays views as tabs, and the title bar in both the side panel and full screen. There the image stands in for the listing's logo or the connector's icon. Not every organization or conversation offers this feature, which is called a declared icon.